A designer whose admin manages plugins may find that the plugin they want for Claude Cowork isn't available yet. That does not block a pattern consistency audit (a search for existing surfaces that already use a similar pattern): the prompt runs fine with no plugin installed. Where it is available, a head start comes from skills already set up to inventory components and cross-reference their locations. Those design-system skills ship in the optional Design plugin.